# Questions and Answers: Self-Improvement at Clay and Cainex

Both companies appear in "The Claude Code guide for startups" by Michael Segner, dated August 20, 2026.

**What does Clay consider a moat?**
Kareem of Clay said, "I think the moat for any company right now is that it needs to be self-improving." He called Clay a "self-learning revenue engine."

**What does that engine learn?**
By his account, the more a customer uses Clay, the more Clay knows who that customer's best customers are, what to say, and what has and hasn't worked. He described the race as one of getting to distribution fastest.

**Does the same thinking shape how Clay builds?**
Kareem said Clay builds something repeatedly, and by the fourth time knows everything that's needed and gets it right. He said the company doesn't necessarily throw things away; it rebuilds them with more clarity.

**What is Cainex's loop?**
Cainex combines agents with deterministic checks to read medical records and generate codes that direct hospital billing. Auditors review an agent's output, and Claude Code then reads their corrections and revises the agent's instructions.

**Did it work from the start?**
No. Co-founder and CTO Uriah Israel said the first version overfitted. It would "fix" things by encoding the specific case, so the team was "accumulating patches instead of getting smarter."

**How did Cainex correct that?**
Israel named two changes to the approach: forcing general principles, and capping how many specifics can enter a change at all.